`runner.params` holds the conversation so far for a Claude TypeScript SDK beta tool runner, and it is the basis for retrying a streamed turn. With `stream: true`, tool-input JSON that cannot be parsed at all rejects the `for await` loop. Wrap the loop in try/catch, rethrow `Anthropic.APIError`, cap consecutive failures, and build a new runner, since a consumed one cannot be iterated again.

```typescript
// runner is declared with let, from client.beta.messages.toolRunner with stream: true
for (let attempt = 0; ; attempt++) {
  try {
    for await (const messageStream of runner) {
      await messageStream.finalMessage(); // check stop_reason here
      attempt = 0; // the cap is on consecutive failures
    }
    break;
  } catch (err) {
    if (err instanceof Anthropic.APIError || attempt >= 2) throw err;
    runner = client.beta.messages.toolRunner({ ...runner.params });
  }
}
```